Sign in with Claude, the beta option for entering other apps with a Claude account, keeps a user's Claude content out of the exchange. Approving a sign-in doesn't share chats, projects, files, or memory. The app also never sees the credentials used to log in to Claude, such as a Google password or a login link. One exception matters: connecting the app to Claude is a separate step, and once a user does that, Claude can send the app information from their chats.